**Q: Our team keeps skill definitions in our app's repo. Do I have to upload each one before a Managed Agents session can use them?**

No upload is needed. Claude Managed Agents (beta) can load skills, which are reusable filesystem-based instructions and resources, straight from your code base. Mount the repository on the session with a `github_repository` resource. When the session starts, the platform scans the `.claude/skills` directory at the repository's root and makes every skill it finds there available to the agent. You skip the workspace upload, and you leave these skills out of the agent's `skills` array. This applies to cloud sandboxes. On Amazon Bedrock, agents get skills from folders instead of from a GitHub repository.